**So I wrote `client.beta.sessions.retrieve(event.id)` in my Python handler for Managed Agents webhooks, thinking an `id` is an `id`. Then I noticed another `id` nested under `data`. Are those interchangeable?**

They aren't. The top-level `id`, which starts with `whe_`, identifies the webhook event. Its job is deduplication, because every retry of the event carries it unchanged. It is not a session ID, so it doesn't belong in a session lookup.

The nested `data.id` holds a resource ID such as `session_01XYZ...`, but it is deprecated. For Claude Managed Agents sessions, use `data.session_id` instead. Your handler then uses two values for two purposes: `event.id` to recognize an event that it has already processed, and `event.data.session_id` to retrieve the session.